**Experienced with Claude's streaming events, new to unbuffered tool input. What new event types do I need to handle?**

None. Fine-grained tool streaming, the Claude API feature enabled per tool with `eager_input_streaming: true`, reuses the Streaming messages events that standard tool use already sends. Your client does the same job as before: start an empty string when a `tool_use` block opens, append each `partial_json` fragment from the `input_json_delta` events, and parse the result at `content_block_stop`.

The difference is what you may assume about that string. The server hasn't validated it, so guard the parse against failure. When the accumulated text won't parse as JSON, you can return that input to Claude.